**Beta header reference: `managed-agents-2026-04-01`**

`managed-agents-2026-04-01` is the beta header for Claude Managed Agents on the Claude API. A beta header gives access to a feature before it becomes part of the standard API. Memory stores in self-hosted sandboxes fall under this header, so requests that use them have to carry it. In that setup, a worker you run downloads each attached store into the sandbox and syncs the agent's changes back. The value to send is:

```text
managed-agents-2026-04-01
```